Anthropic's deal-sourcing skill, in the anthropics/financial-services repository, gives a cold email to a founder or CEO four parts. It opens with a brief intro of the sender and the firm. Next it explains why the company caught the sender's attention, citing something specific about product, market position or growth. The third part says what the firm is looking for: partnership, not just a transaction. It closes with a soft ask such as "Would you be open to a brief conversation?"